**Why a rewind in an old Claude Code session can fail**

If `/rewind` reports `No files were restored` in an older Claude Code session, the file snapshots behind the chosen checkpoint (a restore point for Claude's file edits) may be gone. Snapshots do not last forever. The retention sweep deletes them, and the default timing is roughly 30 days counted from the last time the session saved a snapshot. When you need snapshots to stay available beyond that period, set `cleanupPeriodDays`.